A backend developer has three coding agents going at once, one on her laptop and two on remote machines, and she keeps losing track of which is doing what. She wants one workbench that is still, at heart, a command line.

Warp is aimed at this. The North American software startup, a Claude Platform customer profiled in Anthropic's Warp case study, is building what it calls an agentic development environment: a workbench for running, managing and scaling agents. The product is grounded in an open-source terminal that had over 60k GitHub stars at the time of the case study. The developer keeps working in a terminal, runs coding agents such as Claude Code and Warp Agent there, and can place them locally or in the cloud.